**Q: I paused a misbehaving session on self-hosted Claude Managed Agents 0.14.0. It stays paused through the upgrade, right?**

Don't count on it. A session that was paused individually in 0.14.0 can run again once you've upgraded.

To make sure that it stays stopped, pause the agent that the session belongs to, and do it before you upgrade. Be aware of the wider effect: pausing an agent halts every session of that agent, not only the one you're worried about. If the same agent has other sessions doing useful work, they stop too, so check what else it's running before you pause it.